# How to change the relaunch deadline for Claude Desktop in the Enterprise Admin Console

The Enterprise Admin Console is where administrators manage Claude Desktop 3P, the deployment in which the app sends model requests to the organization's inference provider. Many console changes take effect only after the app relaunches. Connection and credential settings are the clearest case: apart from the model list, they never change in a running session.

**The default.** A user has 24 hours to relaunch. The app then requires a restart, which it performs itself after 2 minutes without activity. On Claude Desktop 20.12914.0 or later, it can postpone this restart by as much as six hours for the user's unfinished work.

**Setting a different deadline.**

1. Open the **Telemetry & updates** page of the console.
2. Find **Configuration relaunch window**.
3. Enter a number of hours from 0 to 336.

A value of 0 removes the waiting period, and the app requires the restart as soon as it sees the change. A value of 336 is the longest window available. If you move the organization to a new gateway address and want devices to switch sooner, shorten the window, because sessions that are running keep the old connection.

**Who hears about it.** A new gateway address affects where users' apps connect, so the organization's Owners get an email alert that identifies the administrator who made the change. The same alert goes out for changes that affect where apps sign in or what can run on users' devices, and that includes adding, removing, or reordering permission policies.